# An exact Python version number that still fails

Hannah, a researcher at an organization with Verified status, starts her plugin's MCP server with `uvx <package>==1.2.3` and assumes it's pinned. For the Claude plugin directory, a PyPI version alone isn't a pin, because a project's owner can add files to a release after it's published.

Pinning means starting the server with `uv run` and committing a `uv.lock` that has a wheel from PyPI for each package. She uses this `.mcp.json` entry, keeping the options in this order and substituting her server name and script. Claude Code sets `${CLAUDE_PLUGIN_ROOT}` to the plugin's installation directory.

```json
{
  "mcpServers": {
    "my-server": {
      "command": "uv",
      "args": [
        "run",
        "--directory", "${CLAUDE_PLUGIN_ROOT}",
        "--project", "${CLAUDE_PLUGIN_ROOT}",
        "--frozen", "--isolated", "--no-dev", "--no-build", "--no-config", "--no-python-downloads",
        "${CLAUDE_PLUGIN_ROOT}/server.py"
      ]
    }
  }
}
```